Getting an existing booking into an itinerary does not have to mean typing it in. Forwarding the confirmation is one route, and connecting an email account is another, provided the account is a supported one. A traveler can also describe the addition or edit to Claude or to the service's own assistant, or enter it directly. These options belong to Tineo, whose edits affect its own itinerary and not the booking held by the provider.